`anthropic-ai/sdk`, Anthropic's PHP SDK package, first uses Claude API version `2026-10-21` at version 1.0.0. The upgrade to 1.0.0 is done with Composer's `require` command, shown below. Running `composer update` alone stays within the project's current version constraint. PHP calls to models numbered 4.6 or lower on Amazon Bedrock should remain on the SDK version they use today.

```bash
composer require "anthropic-ai/sdk"
```